**Which Claude API endpoint does a self-hosted sandbox worker use to pick up jobs?**

That is Poll for Work, a beta endpoint on the Claude API: `GET /v1/environments/{environment_id}/work/poll`. It long polls the queue of work items belonging to a self-hosted sandbox environment. Long polling means the request can stay open briefly while it waits for an item to arrive, with the wait set by the optional `block_ms` query parameter.

The only path parameter is `environment_id`, a string that identifies which environment's queue to read. You normally won't call this endpoint yourself, because the pre-built environment worker in Anthropic's SDKs and CLI polls it automatically.